Prompt injection, as Anthropic Deputy CISO Jason Clinton defines it in his CISO guide to agentic AI, occurs when an attacker hides instructions inside content an agent reads and the agent follows the attacker instead of the user. Any agent that touches untrusted content could be exposed, depending on how robust the model's defenses are. Clinton says that as models grow more capable they are getting meaningfully better at resisting injection, and that attack success rates keep falling but are not zero.